**Our shared wrapper around the OpenAI SDK adds `temperature` and `top_p` to every call. Which values should it send for `claude-opus-5-6`?**

Send neither field. In Anthropic's OpenAI SDK compatibility layer, Claude 4.7 and later models, a group that includes `claude-opus-5-6`, return a 400 error when `temperature` is below 1 or when `top_p` is anything other than `0.99`. Claude Mythos Preview follows the same rule. Have the wrapper drop both parameters for those models, so that the Python call looks like this:

```python
import os

from openai import OpenAI

client = OpenAI(
    api_key=os.environ.get("ANTHROPIC_API_KEY"),
    base_url="https://api.anthropic.com/v1/",
)

response = client.chat.completions.create(
    model="claude-opus-5-6",
    messages=[{"role": "user", "content": "Summarize TCP in one line."}],
)
```